**Q: Rust SDK, single workspace member: fetch, edit, kick out. Methods and HTTP verbs?**

In the Anthropic Rust SDK, all three are on the beta resource `client.beta().organization().workspaces().members()`. They share one path that identifies the workspace and the user: `/v1/organizations/workspaces/{workspace_id}/members/{user_id}`.

| Task | Method | Verb | Awaited type |
| --- | --- | --- | --- |
| Fetch | `retrieve(MemberRetrieveParams)` | `GET` | `BetaWorkspaceMember` |
| Edit | `update(MemberUpdateParams)` | `POST` | `BetaWorkspaceMember` |
| Remove | `remove(MemberRemoveParams)` | `DELETE` | `MemberRemoveResponse` |

Two details are easy to guess wrong. The `update` method sends `POST` rather than `PUT` or `PATCH`. The method that sends `DELETE` is called `remove`, not `delete`, and it's the only one of the three that returns its own response type, `MemberRemoveResponse`, instead of a `BetaWorkspaceMember`.